An account name sent bare to CAIS's assistant leads to an empty result: CAISey looks for the name among its households and does not find it, according to Anthropic's Claude for Financial Advisors plugin. Claude is told to avoid this by adding the word "account" after the name, which produces a phrase such as "the Vasquez Family Revocable Trust account". The instruction is one of the question-writing rules in the plugin's `ask-caisey.md`.